**Version numbers shared by Opus and Sonnet for advisor use on Google Cloud**

Four version numbers, 4.6, 5, 5.5 and 5.6, appear for both Claude Sonnet and Claude Opus, while 4.7 and 4.8 appear for Claude Opus alone. That gives six Opus models and four Sonnet models. The list in question belongs to the advisor tool, which has an executor model consult a stronger advisor model, as offered in beta through the Messages API on Claude Models on Google Cloud (Anthropic managed).